**Narrowing arguments for QuickBooks aging in report-builder**

The report-builder skill in Anthropic's small-business plugin names three arguments for narrowing QuickBooks aging reports. A top-N cap returns only the biggest balances. A minimum days-overdue threshold drops the current bucket entirely. A minimum dollar threshold drops the long tail of small balances. The skill says the useful shape for a report is "the twenty largest balances at least one day overdue," which always fits. If the owner needs every line, Claude pulls the detail report per customer rather than for the whole book at once.